**Coming from the Zoom Meeting SDK. I assume `meetingNumber` and `passWord` don't carry over to the Video SDK on Android, correct?**

Correct. The Android Video SDK skill in the Zoom plugin, a partner-built Claude plugin in Anthropic's knowledge-work-plugins GitHub repository, warns against using Meeting SDK payload fields in Video SDK flows, and it names `meetingNumber` and `passWord` specifically. A Video SDK session is joined with a different pair of values: a `sessionName` and a token. That token is short-lived and is generated by your backend using the Video SDK Key/Secret. When adapting join code that you wrote for the Meeting SDK, leave those two fields out and have the Android app join by `sessionName` plus token after it initializes the SDK.